`ManagedAgentsUserToolConfirmationEventParams`, in the namespace `Anthropic\Beta\Sessions\Events` of the PHP SDK, builds the event that answers a paused Claude Managed Agents tool call. Its `with()` method takes `result`, either `'allow'` or `'deny'`, and `toolUseID`, the ID of the paused tool-use event. The object is sent in the `events:` array. This form needs PHP SDK 1.0.0 or later.

```php
use Anthropic\Beta\Sessions\Events\ManagedAgentsUserToolConfirmationEventParams;

$client->beta->sessions->events->send(
    $session->id,
    events: [
        ManagedAgentsUserToolConfirmationEventParams::with(
            result: 'deny',
            toolUseID: $event->id,
        ),
    ],
);
```